# How to Manage What Claude Remembers

These steps cover the memory that Claude uses in chat and in Claude Cowork, as Anthropic described it on August 25, 2026.

**1. Open the settings.** Go to Settings > Memory. This is where you turn memory on and control what Claude remembers.

**2. Read the files under Topics.** Everything Claude remembers appears in Memory settings as a list of short files under the heading Topics. You can open and read each one.

**3. Edit or delete a file.** Any file can be changed or removed. A fix made once applies from then on: if a file holds your company's old name and you correct it, every later conversation gets the name right.

**4. Chat as usual.** You do not need to say "remember this." Claude adds topics as the conversation goes along rather than writing a summary once it is over. Mention that a deadline has moved to September, and your next conversation knows.

**5. Pause or reset when you want to.** Both options are available at any time.

**6. Choose whether to include sensitive topics.** The setting "include sensitive topics in memory" is off by default. Anthropic offers it because a subject that one person considers sensitive may be one that another person finds useful for Claude to remember. With it on, Claude remembers things like a gluten allergy when it suggests recipes for weekly meal prep. You can switch the setting off again at any time.